Resuming a halted study depends on three kinds of concern: safety, protocol compliance and data quality. Once these have been addressed to the satisfaction of the sponsor, the Institutional Review Board and/or the Food and Drug Administration, the study may resume. That condition is given as customizable example text in Section 10.1.2 of FDA-Clinical-Protocol-Template.md, an asset of the clinical-trial-protocol skill in the anthropics/healthcare GitHub repository.